`new([new("claude-opus-4-8")])` is how the Anthropic C# SDK writes the array form of server-side refusal fallbacks, which states the model that serves a declined request. It is assigned to `Fallbacks` on a beta messages request and uses the same `server-side-fallback-2026-07-01` beta as the `"default"` form. The outer `new(...)` is mandatory, since a bare `[...]` does not compile there. The form is documented only for the Claude API and Claude Models on Google Cloud (Anthropic managed), and `claude-sonnet-5-5` and `claude-sonnet-5-6` restrict which models it may name.

```csharp
Fallbacks = new([new("claude-opus-4-8")]),
Betas = ["server-side-fallback-2026-07-01"],
```